**Q: Where did MVB Bank actually begin its AI effort? Picking a model?**

It began with infrastructure. According to Anthropic's case study on MVB Bank, Joel Hawks, the bank's SVP of AI, Automation, and Data, started by rebuilding MVB's cloud and data infrastructure. Because MVB had decided to build its automation in-house, it had to be able to trust the results. The reasoning was that AI is only as reliable as the data behind it. Clean, monitored data lets the bank catch errors early, and it lets the bank add automation without adding risk. Governance work with Information Security came next, and the model MVB chose, Claude, had to fit those controls.